# Web Search Results in the Claude Messages API: Result Types and Param Types Compared

The Claude Messages API describes a web search result with two closely matched types. `WebSearchResultBlock` is the result block itself, and `WebSearchResultBlockParam` is the input form of the same block.

| Field | `WebSearchResultBlock` | `WebSearchResultBlockParam` |
|---|---|---|
| `type` | `"web_search_result"` | `"web_search_result"` |
| `encrypted_content` | string | string |
| `title` | string | string |
| `url` | string | string |
| `page_age` | string or null | optional string or null |

Both types have the same five fields, and they part ways on `page_age`. Either type allows it to be null, but only the input form allows it to be left out.

A similar pairing exists one level up, in the types for the content of a web search tool result. Each is a union of a list of results and an error object, and the error objects have different names.

| Content type | List form | Error form |
|---|---|---|
| `WebSearchToolResultBlockContent` | array of `WebSearchResultBlock` | `WebSearchToolResultErrorObject` |
| `WebSearchToolResultBlockParamContent` | array of `WebSearchResultBlockParam` | `WebSearchToolRequestErrorObject` |

The two error names are easy to confuse. The result side says `ResultError`, while the input side says `RequestError`.

The error codes for web search results are listed in `WebSearchToolResultErrorCode`, which has six values: `"invalid_tool_input"`, `"unavailable"`, `"max_uses_exceeded"`, `"too_many_requests"`, `"query_too_long"` and `"request_too_large"`.